Four values tell where a plugin marketplace's content comes from: `manual`, `github`, `gitlab` and `public_git`. They appear in the `source` field. A marketplace also keeps one `name` for as long as it exists, reports an `owner` shaped like a plugin's owner (for example `{"type": "organization"}`), and has an `id` that begins with `marketplace_`. In the Plugins API for Claude Enterprise organizations, these fields belong to the object of type `plugin_marketplace`.